An internal IT troubleshooting bot runs on Microsoft Foundry (hosted on Azure). Long diagnostic chats need trimming, yet the most recent error messages must reach Claude exactly as pasted. The developer had a Claude Fable model in mind.

Keep-tail compaction fits the goal. This Messages API beta, enabled by `compact-2026-09-04`, turns the older messages into a summary block, and the app sends the recent turns after it word for word.

The model plan has to change, though. Microsoft Foundry (hosted on Azure) has the shortest list of any platform for keep-tail compaction: Claude Opus 5.5, 5 and 4.8; Claude Sonnet 5.6, 5.5 and 5; and Claude Haiku 5.5. It includes no Claude Fable and no Claude Mythos models. The developer can select one of those seven, or use Microsoft Foundry (hosted on Anthropic), which lists Claude Fable 5.2, 5.1 and 5.